**Q: I inject a short reminder to Claude on every turn, and the reminders pile up in the history. Do I have to strip out the old ones myself?**

You can leave them in if you use turn-scoped system messages, which are in beta with the `mid-conversation-system-clear-at-2026-08-21` header. Put the reminder in a mid-conversation `role: "system"` message and set `clear_at: "next_user_message"` on it.

The message renders for the current turn only. After that it remains in the history but costs no tokens. As a result, per-turn reminders don't accumulate, and they invalidate neither the prompt cache nor the thinking blocks that come later in the conversation.